Quality standards are the part of an AI governance framework that specifies review requirements and accuracy thresholds, according to Anthropic's Enterprise AI Transformation Guide. They define when AI outputs require human verification and when those outputs can proceed autonomously. The guide lists them as one of four critical components, next to access controls, usage guidelines, and compliance protocols.